Webhook Ingress and Recovery are two of the three parts of the High-Volume Meeting Platform architecture in the partner-built Zoom plugin for Claude. Ingress runs in order: Signature Verification, then a Durable Queue, then Projection Workers, ending in the Meeting State Store. Recovery has three components: Retry Workers, a Reconciliation Poller and DLQ Replay, where DLQ stands for dead-letter queue, a holding place for messages that failed processing.